`GET /v1/organizations/analytics/cost` is the Claude API's "Get Cost By Dimension" endpoint, part of the beta organization analytics API. A call to it returns cost figures in USD for a range of dates, and those figures are broken out by dimension. The HTTP method is GET, and the request line is:

```
GET /v1/organizations/analytics/cost
```